The ActiveCampaign plugin is listed in the Claude marketplace on claude.com. It provides marketing automation, CRM (customer relationship management) and email marketing, all powered by ActiveCampaign. With it, a user can manage contacts, campaigns, automations and deals without leaving Claude. Its marketplace listing also says that the plugin gives users AI-powered marketing insights from within Claude.